Workload Identity Federation on Claude Platform is supported by three Admin API resources, each with its own ID prefix:

* `svac_...` marks a service account, the non-human identity that federation tokens and service account keys act as.
* `fdis_...` marks a federation issuer, a registered OIDC identity provider whose tokens may assert workload identity for the organization.
* `fdrl_...` marks a federation rule, which maps issuer tokens to service accounts and scopes.

Endpoints for all three require an access token with the `org:admin` scope.